**Q: I've seen the order, payment link, refund and settlement tools in Paytm Payment Gateway for Claude. I think there's also one for subscriptions. Am I remembering correctly, and is there anything else?**

Your memory is correct. Paytm Payment Gateway on the Claude marketplace includes `fetch_subscription_status`. Two more tools sit outside the four groups you named: `fetch_payment_options` and `fetch_card_bin_details`. Those three, added to the three order tools, two payment link tools, two refund tools and two settlement tools, make up the full set of 12 on the listing. Paytm Payment Gateway connects a Paytm merchant account to Claude, and all of its tool names share the `fetch_` prefix.